**Code review: per-turn reminders in a Python agent loop for Claude Fable 5.1**

This loop, written for the Anthropic Python SDK, tries to keep one reminder in the conversation:

```python
# submitted version
text_only = [b for b in response.content if b.type != "thinking"]
messages.append({"role": "assistant", "content": text_only})
if old_reminder in messages:
    messages.remove(old_reminder)
messages.append({"role": "user", "content": tool_results})
```

**Comment 1.** The filter changes the assistant turn. Claude Fable 5.1 histories should receive `response.content` untouched, thinking blocks and all.

**Comment 2.** Removing `old_reminder` edits an earlier turn. The Claude API runs a prefix check that passes a thinking block only when the system prompt, tools and messages before it are unchanged. Injecting and then deleting reminders fails that check, and it invalidates the prompt cache from the deleted message onward. Summarizing old turns in place or changing the system prompt mid-session would do the same damage.

**Suggested fix.** Use a turn-scoped system message, a `role: "system"` entry that the API clears once a later user message exists. The feature is in beta, so the call passes its header:

```python
response = client.beta.messages.create(
    model="claude-fable-5-1",
    max_tokens=16000,
    betas=["mid-conversation-system-clear-at-2026-08-21"],
    tools=tools,
    messages=messages,
)
messages.append({"role": "assistant", "content": response.content})
# ...run the tools and build tool_results...
messages.append({"role": "user", "content": tool_results})
messages.append(
    {"role": "system", "content": REMINDER, "clear_at": "next_user_message"}
)
```

Here `REMINDER` is the reminder string. Old copies stay in the array unchanged. After clearing, the model does not see them and they cost no input tokens.

**Comment 3.** If the agent later needs different instructions or tools, it should send a mid-conversation system message and leave the `system` and `tools` parameters as they were.